To make clear which intellectual property license comes with contributed work, Anthropic, PBC needs a signed agreement on file from every contributor, showing that they accept the license terms. Signing leaves contributors' rights to use their own contributions for other purposes unchanged, and the document says it exists for the protection of contributors, of Anthropic, PBC and of the Company's users. These statements open version 2.2 of the claude-code-playground Individual Contributor License Agreement, known as the CLA.